The Human Resources plugin in the Claude marketplace covers policy guidance as one of its listed uses. Its example for this use concerns PTO, meaning paid time off: "Summarize our PTO policy and how it applies to part-time employees." The prompt asks for two things, a summary of the organization's PTO policy and an explanation of how that policy applies to one group of staff, those who work part-time.